**Command-line flags accepted by the MCP Inspector TUI**

The MCP Inspector TUI, the Inspector's terminal interface, takes two groups of connection flags. For an ad-hoc server it accepts the shared server-selection flags `--server-url`, `--transport`, `--header`, `-e`, and `--cwd`, plus `--protocol-era`. It also accepts the OAuth client flags, of which there are five: `--client-id`, `--client-secret`, `--client-metadata-url`, `--client-config`, and `--callback-url`.